**109,778 installs in the Claude marketplace**

The figure 109,778 was the install count displayed on the Claude marketplace page of a Python plugin for Claude Code. That plugin supplies real-time type checking, error detection and code intelligence for `.py` files and `.pyi` stub files, using Microsoft's static type checker Pyright. The listing that carried this undated total belongs to Pyright LSP.